An open-source maintainer, Jonas, receives a pull request touching sixty files. He asked for comments file by file and now has sixty separate lists, with the same complaint repeated a dozen times and nothing showing what matters most.

Claude Code's dynamic workflows cover this case. A dynamic workflow is a script that Claude writes to orchestrate many subagents, its worker agents. For a pull request, the workflow assigns one reviewer to each changed file. All of their findings then go to a single further agent, which ranks them and removes duplicates. Jonas asks:

```text
use a workflow to review every file changed in this PR for correctness issues, then merge the per-file findings into one ranked summary
```

He ends up with one ordered summary instead of sixty lists. Every paid plan includes dynamic workflows, though on Pro he has to turn on the Dynamic workflows row in `/config` first.